**Letting outside messages reach a running session**

Each time a test pipeline goes red, Dmitri, a release engineer, copies the failure notice from his team chat and pastes it into Claude Code. He would prefer the notice to arrive without him acting as the courier.

A Claude Code channel fits this. A channel is an MCP (Model Context Protocol) server that pushes messages directly into a session. Because the message lands in the session itself, Claude can react to external events such as CI results, monitoring alerts, or chat messages.

Dmitri has two routes. He can use one of the officially supported channels, or he can build his own MCP server that acts as a channel. With either one connected, the CI result is pushed into the session and Claude reacts to it there.